The container is pushed, but a DevOps contractor setting up Anthropic's Long-Horizon Coding Agent Demo still has nothing in AWS Bedrock AgentCore to run the agent. The missing piece is the AgentCore runtime, which `make create-runtime` creates. He runs it the first time only. Its output includes an `agentRuntimeId`, and he copies that value into `Makefile.local` under the name AGENT_RUNTIME_ID. Once the ID is recorded, `make update-runtime-env` updates the runtime environment.

```bash
make create-runtime
# Copy the agentRuntimeId from the output into Makefile.local as AGENT_RUNTIME_ID
make update-runtime-env
```

He keeps the ID handy, because the GitHub Actions variable `AGENTCORE_AGENT_ID` also takes the runtime ID from the `make create-runtime` output.